**If I install the Claude Platform MCP tunnel Helm chart with default values, what must already exist on the Anthropic side?**

A Workload Identity Federation rule with the `workspace:manage_tunnels` scope. The chart's default, `setup.enabled: true`, selects Managed mode, which is Helm's name for programmatic access in MCP tunnels (research preview), and that mode requires the rule.

With it in place, the setup component does the credential work:

1. It authenticates to the Tunnels API through Workload Identity Federation.
2. It fetches the tunnel token.
3. It generates a CA and server certificate locally.
4. It registers the CA.

No long-lived secret is copied by hand. If you won't have such a rule, set `setup.enabled: false` and provision credentials manually.